The prerequisites for setting up a Linked billing app number three. Linked billing is the beta Claude API feature through which customers pay for a product's Claude usage from their own Claude organizations. The person doing the setup needs the Admin role in the Claude organization for every step. The back end needs an identity provider that issues it short-lived tokens through Workload Identity Federation. The organization itself must pay Anthropic directly for API usage, with prepaid credits or invoiced billing. Paying through a cloud marketplace disqualifies an organization from billing customers this way.